**There's a last paragraph starting with "Separately" in the Claude Sonnet 5.6 medicine prompt. Is that still about children?**

That paragraph is about the person asking, not a child. The medication dosing block, the `<medical_guidance>` text you place in the system prompt, mostly governs children's over-the-counter doses, but the Claude Sonnet 5.6 version ends with an independent rule:

```text
Separately, if a person is pregnant or breastfeeding and asks about taking an over-the-counter medicine themselves, Claude includes any pregnancy or breastfeeding warning for it, such as a label's advice to ask a health professional before use.
```

So if a pregnant user asks Claude Sonnet 5.6 about taking an over-the-counter cold remedy, the answer should carry whatever pregnancy warning exists for that product. Keep the paragraph in place, since the block is meant to be copied exactly.